**Study questions: Claude launches in mid-2024 and the tool use loop**

The answers below match the evaluation data in the Claude Cookbook guide "Retrieval augmented generation", published July 2, 2024.

**Did tool use and Claude 3.5 Sonnet arrive together?**
No. They were two distinct events. Tool use became available first, on May 30, 2024. General availability of Claude 3.5 Sonnet followed on June 20, 2024.

**What happened on June 20, 2024?**
Claude 3.5 Sonnet became generally available, three weeks after tool use.

**Which got Claude.ai and the Claude iOS app first, Canada or Europe?**
Europe did. Anthropic launched both there in May 2024, and Canada came next in June 2024.

**How do these events sort by month?**

| Month | Events |
|---|---|
| May 2024 | Claude.ai and the Claude iOS app launched in Europe; tool use became available on May 30 |
| June 2024 | Claude.ai and the Claude iOS app launched in Canada; Claude 3.5 Sonnet became generally available on June 20 |

**How does an application know that Claude wants to use a tool?**
The Claude API response carries a `stop_reason` of `tool_use`, which indicates that Claude has decided to use one.

**Who runs the tool in this workflow?**
The application does, client-side. It first pulls the tool name and input out of Claude's request and then executes the tool code.

**How does Claude learn the outcome?**
The application continues the conversation by sending Claude a `tool_result` content block.